**Q: Where does m5-onboard put the firmware it downloads, and is it OK to delete it?**

Deleting it is safe, because the next run downloads the firmware again. The m5-onboard skill in the cwc-makers plugin, which flashes UIFlow 2.0 firmware onto M5Stack ESP32 devices, caches downloads at `~/.cache/m5-onboard/`, or at `$XDG_CACHE_HOME/m5-onboard/`. If the directory is missing, the skill creates it at mode 0700.

Cached files are checked twice. Each one is MD5-verified when it is written, and it is verified again on a cache hit, meaning a later run that finds the firmware already in the cache.